# Reference: the next request after an unfinished server tool call

Calls to server tools and to the MCP connector can't be async in the Claude Messages API, but they can share a request with async tools. A response may then contain a `server_tool_use` or `mcp_tool_use` block that has no result. You recognize one by its `id`: no later block in that response carries it as `tool_use_id`. The API runs the call when your next request arrives, and the response's `stop_reason` decides what that request should hold.

Three terms appear below. A running result says that one of your calls is still in progress, a late result is sent for an earlier call in a later request, and a wait call is Claude's call to the wait tool.

| `stop_reason` | What to send |
| --- | --- |
| `pause_turn` | The response itself, with no `user` message following it |
| `tool_use` | One `user` message that answers the response's `tool_use` blocks |
| Anything else, such as `max_tokens` | `messages` without that response |

**With `pause_turn`,** save any late result until after the next response that isn't paused. The API does accept one alongside the paused response. The risk is that Claude might read it as text inside the other tool's output, tell the user, and wait.

**With `tool_use`,** the first result for a call may be a running result, and late results for earlier calls may share the message. Don't hold a wait call in this situation.

**With other values,** the response has no place in the history you send next, so omit it.